**Q: I'm rolling Claude Desktop out to hundreds of machines on our own inference provider. Do I have to test every single one for compatibility first?**

No. For a fleet deployment of Claude Desktop on third-party (3P), the standard app with a managed configuration for third-party inference, run the readiness check on one device of each hardware model before the broad rollout. The check is a standalone program, needing no installation or sign-in, that confirms whether a device can run Claude's virtual machine for tasks. Sampling by model identifies unsupported models early. If you buy six laptop models, that is six test runs. For Windows virtual desktop infrastructure, run it on one desktop in each pool, because Claude's virtual machine starts there only where the hosting platform exposes nested virtualization.